A team lead at a logistics firm writes services in Go. She likes a Python example of a tool-using AI agent but asks whether her engineers must adopt it as written, and whether it is ready for live traffic.

The example is the `agents` reference implementation in anthropics/claude-quickstarts, and the answer to both questions is no. Its README says the implementation is not prescriptive, that the core logic is under 300 lines of code, and that it deliberately lacks production features.

The README invites developers to translate the patterns to their own language and production stack, and it notes that Claude Code can help with that translation. Her team can therefore read the short Python core, carry its patterns into their Go services, and supply the production features themselves.